**Q: If I change three Claude Tag settings on a Slack workspace in one request and one value is rejected, none of the three get saved. Have I got that right?**

You have. Update Slack Workspace in the Claude Tag beta API, `POST /v1/organizations/claude_tag/slack_workspaces/{id}`, stores no setting from the request if any value in it is refused. The update is also partial, so you only need to send the settings that you want to change. Any setting left out of the request keeps its current state. Sending a setting as null clears it, after which the workspace inherits that setting.